Chidi has checked his approval tool's reply character by character. It returns exactly `{"behavior": "allow"}`, and Claude Code still says `Permission prompt tool returned an invalid result`.

One cause to check is something he never wrote. A tool passed to Claude Code's `--permission-prompt-tool` flag, which allows or denies tool calls, must return one text block and no `structuredContent`. The MCP SDK used to build the tool may add `structuredContent` on its own. Preventing that depends on how the tool is registered:

- **`FastMCP` or `MCPServer` from `mcp.server`:** register it with `structured_output=False`.
- **`FastMCP` from `fastmcp`:** register it with `output_schema=None`, and return a string.
- **MCP TypeScript SDK:** register it without `outputSchema`.

Two of these libraries have a class called `FastMCP`, so Chidi should check his import line before choosing the option.